**Cost accounting for a batching reminder on Claude Fable 5.1**

Before adding an instruction to every turn of an agent loop, it helps to compare what the instruction costs with what it saves. This note does that for the tool-call batching reminder on Claude Fable 5.1.

**Where the waste comes from.** When a request names several things to fetch, Claude Fable 5.1 usually issues the calls in parallel. In custom coding agents, bash-and-editor harnesses and computer use, the next independent calls are often only implied by the task, and the model might then make them one per turn.

**What the waste is made of.** Each extra turn spends tokens, one more round trip to the API, and wall-clock time. Answer quality is not on the list: one call per turn does not affect it, so the case for the reminder rests on efficiency alone.

**What is added.** A single sentence, which has the model plan privately and then ask for all mutually independent items together:

```text
First privately list what you need next; then request every item that doesn't depend on another's result in this one response.
```

**What repetition costs.** The sentence can be sent each turn as a turn-scoped system message, a beta feature enabled by the `mid-conversation-system-clear-at-2026-08-21` header. Such a message has `role: "system"` and `clear_at: "next_user_message"`. After many turns the `messages` array holds many copies, yet input cost does not grow with them. Copies that the API has cleared are hidden from the model and are charged no input tokens, so only the newest one is read. Leave the cleared copies unchanged, because deleting or rewriting them invalidates the thinking blocks that came after.